Stuck with a menu open inside a Claude artifact, a paralegal named Beatrix keeps grabbing the mouse to click back to her chat. One key does the job in the current artifact panel, the panel that holds an artifact beside the conversation.

Escape first closes any open menu or pop-up. Further presses step outward until focus reaches the artifact panel, which stays open. With focus on the panel itself, one more Escape closes it. On one of the header's buttons, Escape acts on that button instead.

Legacy artifacts are an exception. They are recognizable by controls at the top of the panel to view the code, copy the content, or download it, and they don't have the Escape route out of their content. An artifact opened on its own page from the Artifacts tab has no panel to close.